One reusable function carries every HTTP request in the example server of the Python MCP Server Implementation Guide (mcp-builder skill, `anthropics/skills`). It opens an `httpx.AsyncClient`, awaits `client.request` on `f"{API_BASE_URL}/{endpoint}"` with `timeout=30.0`, runs `response.raise_for_status()`, and gives back `response.json()`. Additional keyword arguments are forwarded to the request, which is how the search tool passes its query parameters. The function is `_make_api_request(endpoint, method="GET", **kwargs)`, called like this:

```python
data = await _make_api_request(
    "users/search",
    params={
        "q": params.query,
        "limit": params.limit,
        "offset": params.offset
    }
)
```